At a trade-show booth, a drone-survey company demos a mission planner built on the Claude Messages API. Each request carries a long system prompt and dozens of tool definitions, and the first visitor after setup watches a blank screen for an awkward moment.

That visitor is paying the cache-miss penalty: nothing is in the prompt cache yet. Cache pre-warming addresses this by loading the system prompt or tool definitions into the cache before a user triggers a real request. Doing so can shorten time-to-first-token (TTFT), the wait until the reply starts, on the first interaction.

The booth software sends one request with `max_tokens: 0`, a placeholder user message, and a `cache_control` breakpoint on the last block that real requests share. The cache lifetime still applies: with the default 5-minute cache, the pre-warm should be repeated at least every 5 minutes, and longer gaps call for the 1-hour cache.